**An assistant turn with nothing left in it**

Consider a kept assistant turn that consisted only of reasoning blocks. When recent turns are reinserted after a `compaction` block (the summary from threshold compaction, a Claude Messages API beta), stripping that turn leaves it empty, so the application drops it, as the Python line below does for its list of kept messages. Turns with text or tool blocks stay, and those blocks are not edited. The two block types taken out of the assistant turn are `thinking` and `redacted_thinking`.

```python
preserved_messages = [
    message for message in preserved_messages if message["content"]
]
```